Hand-written input checks should be unnecessary in a Python MCP server built with Anthropic's mcp-builder skill. Every tool instead takes its input through a Pydantic model whose fields are typed explicitly, described and constrained, for example an optional integer limited to the range 0 to 1000:

```python
param2: Optional[int] = Field(default=None, description="Optional integer parameter with constraints", ge=0, le=1000)
```

The rule that all tools use a Pydantic `BaseModel` with `Field()` definitions appears in the Tool Configuration group of the checklist in the skill's Python MCP Server Implementation Guide.